The response to a failed attempt at removing a project in claude.ai's new projects experience tells a Claude Enterprise organization where to look. Organization settings that refuse the delete show up as 403, and blocking sessions show up as 409. Timeouts, 429 and 5xx responses point to a possible partial delete and to the retry rules. This mapping applies to the Compliance API's Delete project endpoint.